**Denying someone's request for more usage in Claude Enterprise doesn't change their limit, so `read:spend_limits` should be enough for that call, right?**

It isn't. In the Spend Limits API for Claude Enterprise, the scope your Enterprise Admin API key needs is decided by the HTTP method. Denial is `POST /v1/organizations/spend_limit_increase_requests/{id}/deny`, and every `POST` or `DELETE` endpoint requires `write:spend_limits`. The same write scope covers approving an increase request, setting a per-user override (a limit pinned to one member) and clearing that override. `read:spend_limits` is what the `GET` endpoints require, such as listing the requests or reading members' effective limits. A tool that lists requests and then approves or denies them uses both kinds of endpoint, so have your primary owner select both scopes when creating the key.